New campaign briefs can be drafted into full content sets on a fixed timetable. Every weekday at 9am, for instance, Claude Cowork can look in the Content folder for new briefs, run the Marketing plugin's /draft-content skill on each, and save the blog, landing page, emails and ad copy to a campaign subfolder. The feature behind this is the scheduled task, created by asking Claude for one or through Scheduled in the sidebar.